**In openshell-policy's Run phase, agents can't propose new rules any more, correct?**

Correct. In the openshell-policy design in anthropics/claude-quickstarts (Claude Managed Agents tools in NVIDIA OpenShell sandboxes), proposals are off during Run, the phase that answers "is it held to what we agreed?". The `policy.yaml` file changes only through a reviewed commit that CI proves, and the dispatcher proves every sandbox. Run follows the Discover phase, where proposals are on in staging. Between the two, a person freezes the policy and narrows the ceiling, meaning the most access that kind of agent may ever have, so that it fits the frozen policy.